A startup selling automated neighborhood guides to home buyers assumes that web research needs the frontier model, and its budget reflects that. Before committing, the developer should compare Claude models on cost per completed task, since a cheaper one may deliver similar quality.

Anthropic's Messages API runs on DeepResearch Bench II, a research benchmark graded against expert-derived rubrics, offer one example. On the 44 tasks that every setting answered and the judge fully graded, Claude Fable 5.2 at `high` effort scored 57.7% and Claude Sonnet 5.5 at `high` scored 57.2%. The difference was 0.5 points with a 95% interval of -1.2 to 2.2, so Fable 5.2 was not measurably better. It cost 4.3 times as much: $4.86 per task against $1.13. Fable 5.2 was run before its release.

The developer can generate sample guides with both models at `high` and check whether Fable 5.2 earns its price.